An organization that wants to track how Claude Code is being used, which tools it uses, and what it costs can pull those numbers programmatically as daily aggregates. Productivity metrics are available alongside the cost data and tool usage statistics. The interface that provides them is the Claude Code Analytics API, which became available on September 10, 2025.